A browser that is already signed in to a personal Claude account, or to a different Claude organization, can send a member's Claude for Microsoft 365 add-in sign-in to the wrong place, where the Enterprise Admin Console settings don't apply. The sign is "Signed in as", or "Authorizing for" followed by another organization's name. Before selecting "Authorize", the member should switch to the right organization; after selecting it, they begin sign-in again from the start, and logging out deletes saved Outlook conversations and writing style. Members who can't switch need their work account invited or provisioned by the admin.